A Claude Skill can become more personalized over time when its owner updates the skill file. After applying a design Skill several times, a user may notice patterns, such as consistently wanting bolder color choices, tighter information density or specific typography. Writing that feedback into the file embeds the user's evolving standards. The user can also add new quality gates that matter to them and include screenshots of work they love as reference examples.